A hiking-trail guide app in Ruby has been putting the name `"ridge-route.pdf"` into its request to tell Claude which trail description to read, on the theory that the name identifies the upload.

The Claude Files API identifies a stored file by its ID instead. In the Anthropic Ruby SDK, `client.files.upload` returns an object whose `id` is the value to place in `file_id`. That field sits inside the content block's `source`, and the source's own `type` is `"file"`, distinct from the outer block's `type` of `"document"`.

```ruby
require "pathname"

file = client.files.upload(
  file: Anthropic::FilePart.new(Pathname("ridge-route.pdf"), content_type: "application/pdf")
)

block = { type: "document", source: { type: "file", file_id: file.id } }
```

The block then goes into a user message's `content` array in `client.messages.create`. All of this works without a beta header on SDK 1.64.0 or later.